# Pre-flight checklist: a large batch with tools and a shared prompt

Use this list before sending a big job to the Message Batches API, the asynchronous way to run many Claude Messages requests. It assumes that the requests use server tools and also use prompt caching, in which `cache_control` marks content for the cache.

**Tools**

- [ ] Confirm that no server tool was removed out of caution. Web search, web fetch, code execution, MCP connectors, advisor, and tool search are the full set of server tools, and all of them work in batch requests.
- [ ] Allow extra time if the batch is very large and uses `web_search`. The batch worker throttles that tool for each organization, so that highly concurrent processing does not use up the organization's web-search rate limit, and completion might take longer.
- [ ] Skip writing retry code for that throttling. The batch retries throttled requests automatically.

**Caching**

- [ ] Check that each Message request in the batch includes identical `cache_control` blocks.
- [ ] Move common material into the shared part of the prompt. Requests that repeat the same system messages and the same long document share more cached content and are more likely to hit.
- [ ] Plan a steady stream of requests. Cache entries expire after their 5-minute lifetime, and steady traffic helps to prevent that.

**Expectations**

- [ ] Budget for a range of outcomes. Typical cache hit rates in batches fall between 30 percent and 98 percent, depending on traffic patterns. Hits are best-effort, so completing every caching item above improves the odds and guarantees no particular rate.